**Getting replies back when guests are in the Slack channel**

When `@Claude` declines to answer because a Slack channel includes guests, either the channel's membership or its guest setting has to change. On the membership side, take the discussion to a guest-free channel, or find the guests under **Channel details** → **Members** with the "guests" filter and remove them. Their Slack profiles carry a **guest** badge. On the settings side, a claude.ai organization owner can change Claude Tag's guest setting for that channel; whoever set Claude up in the workspace can tell you who the owners are. Success looks like a mention getting a reply from Claude Tag.